**Q: Can agent view just run a shell command in the background, or does everything I type go to Claude?**

It can run plain shell commands. In the dispatch input of Claude Code's agent view, prefix the command with `!`:

```
! <command>
```

This form runs the command as a background job instead of starting a Claude session. The job gets its own row in the list, and you can attach to it, watch it, and detach from it. Without the `!` prefix, an ordinary prompt dispatches a new background Claude session instead. Agent view is the screen you open with `claude agents`, and it is in research preview, so the interface may change.